**`Gateway was unreachable` in the Claude desktop app**

`Gateway was unreachable` means the Claude desktop app couldn't reach the base URL configured for its LLM gateway (the organization's proxy to the model provider) at startup. Check the URL and the network path by sending a one-token request straight to the gateway's `/v1/messages` endpoint. The command reads shell variables, so export them first:

```bash
curl -sS -w '\n%{http_code}\n' -X POST "$ANTHROPIC_BASE_URL/v1/messages" \
  -H "Authorization: Bearer $ANTHROPIC_AUTH_TOKEN" \
  -H "anthropic-version: 2023-06-01" \
  -H "content-type: application/json" \
  -d '{"model": "claude-sonnet-4-6", "max_tokens": 1, "messages": [{"role": "user", "content": "."}]}'
```

A response containing a `content` field shows that the gateway is reachable and the credential works.